A hospital group's head of staff development expects AI agents to arrive in several departments, and she worries that employees won't know how to work with them and that nobody has set rules for running many at once. HCLTech's Anthropic Center of Excellence was announced with those needs in scope. According to Anthropic's October 21, 2026 announcement of its partnership with HCLTech, the Center would do three things for clients: train client workforces, help engineering teams adopt AI-native practices, and build the organizational controls for running agents safely at scale. If her group were an HCLTech client, the first item would cover her staff, the second its software engineers, and the third the missing rules. The Center is paired with a dedicated Anthropic Business Unit that builds agentic solutions on Claude.